Verification Portal enrollment links aren't canceled by newer ones. Every Claude API call that creates one for a user profile returns a fresh link, and earlier links keep working until their own expiry. When a link has expired, the fix is to create another. An end customer meets this case when the link runs out before an admin or owner of their Anthropic organization opens it and logs in: the portal shows **This invitation has expired** and tells them to ask you for a new one.